An engineering-document search company wants a manufacturer's retained Claude prompts to land in a particular S3 bucket with a particular key. It serves Claude on Amazon Bedrock, and the developer has been reading storage steps written for Claude Platform.

This is Enterprise Frontier Safeguards (EFS), which keeps retained prompts and responses in customer-controlled storage. Platforms on Bedrock set up that storage through AWS. The bucket and key are saved on each end customer's project, not on the account:

```bash
aws bedrock put-project-data-retention-storage \
  --project-identifier "$PROJECT_ID" \
  --model-provider anthropic \
  --storage-destination customer_managed \
  --storage-configuration "kmsKeyArn=arn:aws:kms:us-east-1:111122223333:key/1234abcd-12ab-34cd-56ef-1234567890ab,s3BucketArn=arn:aws:s3:::amzn-s3-demo-bucket,s3BucketOwner=111122223333" \
  --region us-east-1
```

The configuration takes the key's ARN, the bucket's ARN, and the ID of the account that owns the bucket. A `ConflictException` means Anthropic's approval hasn't reached AWS yet, and the command can be retried in a few minutes.